**Q: After enabling web search in the Claude Messages API, my token charges went up too. I expected only a separate search charge. Is that a bug?**

That's expected behavior. Web search usage is charged in addition to token usage, so the per-search fee ($10 USD per 1,000 searches on the Claude API) is only one part of the bill. The content that searches bring in is charged at standard token costs.

Search results are counted as input tokens at two points. The first is within a single turn: when Claude runs one search and keeps searching, the earlier results count as input. The second is in later turns of the same conversation, where those results count as input tokens again. A conversation that searched early and then continues for several turns keeps paying input tokens for those results.